**Handover memo: moving our Claude model filter from Python to TypeScript**

Our Python tool chooses candidate models by querying the Claude Models API, and the logic is moving into the TypeScript backend. These notes describe what the current code does and what carries over.

The existing filter, with `client` as the Python SDK client, keeps every model that supports adaptive thinking and has a context window of 200,000 tokens or more:

```python
[m for m in client.models.list()
 if m.capabilities and m.capabilities.thinking.types.adaptive.supported
 and (m.max_input_tokens or 0) >= 200_000]
```

**Method names stay the same.** The TypeScript SDK exposes `models.list` and `models.retrieve`, just as the Python SDK does, so the port calls methods with identical names.

**Pagination stays automatic.** In Python we iterate the page object from `client.models.list()` directly and never touch `.data`. The TypeScript list call also auto-paginates on iteration, so the new code needs no hand-written paging loop.

**Missing values need the same care.** The Python expression checks `m.capabilities` first because the field can be `None`. If the filter grows to cover more features, remember that some entries inside `capabilities` can also be `None`; `context_management.compact_20260112` is one of them. Check such an entry before reading anything from it.

**Keep the lookup live.** Someone suggested replacing the call with a hard-coded list of models during the port. We are declining, because the Models API returns live context windows, output limits and feature support, and the filter depends on current values.